**When `stop_details` is `null` in a Claude API Messages response**

`stop_details` holds the particulars of a refusal, such as `category` and `explanation`, in a Claude API Messages response. For each stop reason other than `refusal`, including `tool_use`, the field is `null`. Resumable Messages changes this rule: once that feature is turned on, all responses include `stop_details`, and the object's `type` repeats `stop_reason`. An excerpt with Resumable Messages on:

```json
{
  "stop_reason": "tool_use",
  "stop_details": {"type": "tool_use"}
}
```